The `refresh_token` grant renews access in Zoom's authorization code flow, where access tokens expire after 1 hour. According to the zoom-oauth skill in the partner-built Zoom plugin (anthropics/knowledge-work-plugins), the request looks like this:

```bash
POST https://zoom.us/oauth/token?grant_type=refresh_token&refresh_token={REFRESH_TOKEN}

Headers:
Authorization: Basic {Base64(ClientID:ClientSecret)}
```

The skill tells apps to always use the latest refresh token for the next request. If the refresh token itself expires, the app redirects the user to the authorization URL and the flow starts over.